**Shared workspace memory in Claude Tag**

Shared workspace memory is the common pool of notes that Claude Tag, Claude working in a team's Slack channels, keeps for a Slack workspace. Claude Tag records memories as it works, and public channels can add to this pool. A note saved there from one public channel is available when someone asks in another, and that behavior is by design. A team that doesn't want its notes shared this way should do the work in a private channel.